Claude Platform on AWS, Amazon Bedrock, and Amazon Bedrock (bedrock-runtime) are three separately named AWS routes to Claude, and all three support citations. That feature grounds a response in supplied documents and returns the exact passages supporting each claim. The support is described identically for each route: citations are Available in the Messages API, and the coverage extends to all Claude models.